The production schedule at a wholesale bakery gets marked complete as soon as the first review finishes, but the agent keeps editing the file afterward. Night-shift bakers end up printing a draft.

The scheduling app uses outcomes in Claude Managed Agents (beta, header `managed-agents-2026-04-01`), in which a grader checks the agent's work against a rubric after each iteration. A `span.outcome_evaluation_end` event closes one evaluation cycle, which is not always the last. Its `result` field tells the app what occurs next.

With `needs_revision`, the agent starts a new iteration cycle, so the schedule should stay in a working state. With `satisfied`, the session transitions to `idle`, and the schedule can be released for printing. The handler also needs branches for the remaining values: `max_iterations_reached`, `failed` and `interrupted`.